Dmitri's research agent, written with the Claude Agent SDK, depends on an MCP (Model Context Protocol) server that takes about 45 seconds to boot. The connection gives up before the server is ready, so he has been rerunning the script and hoping for a faster start.

He is hitting the default connection timeout. Connections to stdio, HTTP, and SSE servers passed in `options.mcpServers` time out after 30 seconds by default. The `MCP_TIMEOUT` environment variable raises that limit, and its value is in milliseconds, not seconds. To allow one minute, he sets:

```bash
export MCP_TIMEOUT=60000
```

That gives the slow server longer to start. `MCP_TIMEOUT` concerns connecting to the server. How long a running tool call may take is controlled by a different environment variable, `MCP_TOOL_TIMEOUT`.